Daniel, a data engineer, has an old login script that asks questions at the prompt and waits for typed answers. He wants Claude Code on Amazon Bedrock to renew his AWS access when it lapses, and he wonders whether that script can do the job.

The setting for renewal on expiry is `awsAuthRefresh`, placed in the Claude Code settings file. It is intended for a command that modifies the `.aws` directory, and a browser-based SSO sign-in is the typical example. During an interactive session, Claude Code displays what the command prints, so Daniel would see a sign-in URL or a code. He cannot type input to the command, however, which rules out a script that depends on keyboard answers. A browser sign-in such as `aws sso login --profile myprofile` suits the setting. A command whose purpose is printing credentials belongs in `awsCredentialExport`.